**Keeping a chat visible and saving edits automatically**

Someone wanting one conversation on screen next to Claude Desktop's main window could, from 2026-10-13, give that chat its own window with "Open in new window". For people editing files in Code, the Files pane editor gained Auto save, and anyone who did not want it could disable it from the pane's menu. Both features shipped in version 2.37337.1.